**I edited my Claude Managed Agents agent file. Can I see what the `ant` CLI will do before it touches anything, and is there a separate update command?**

Preview with a dry run, then use the same `ant apply` command for both creating and updating:

```sh
ant apply --dry-run -v agents/<name>.md environments/<name>.yaml
ant apply agents/<name>.md environments/<name>.yaml
```

The first line prints the complete plan, field by field, and changes nothing. The second asks you to confirm and then creates the agent (the model, tools and system prompt config) and the environment (the sandbox definition). After any later edit to either file, run that second line again and it updates the resources. You don't need a different verb for updates.